**I upgraded Janssen to 2.2.0 expecting MCP enterprise authorization to just work, and nothing changed. Is it really supported?**

It is supported, but upgrading alone doesn't activate it. Since version 2.2.0, the Janssen Project has been Available for both issuing and accepting ID-JAGs (Identity Assertion JWT Authorization Grants), the tokens that the MCP Enterprise-Managed Authorization extension passes from an enterprise identity provider to an MCP server's authorization server. The support is off by default and sits behind the `identity_assertion_authz_grant` feature flag, so enable that flag first.

Janssen targets revision 04 of the IETF draft that defines ID-JAG, `draft-ietf-oauth-identity-assertion-authz-grant`. Because implementations track different draft revisions, confirm which revision the product on the other side of the exchange targets.